Halfway through the month, a marketing analyst emails IT for the third time to ask how much he is allowed to spend on Claude. His company deploys Claude Desktop with a third-party provider, and he signs in through a Claude apps gateway.

He may find the answer in Settings > Usage. For third-party deployments, Claude Desktop v18.35363.2 (2026-12-04) added the spend limit to that page for people who sign in to a Claude apps gateway that reports one. The limit depends on the gateway, so it appears for him only if his company's gateway reports it.

Settings > Usage also has a "This month" range, which suits his mid-month check. Where cost estimates are on, the page shows a total as well.